Two engineers in a Model Context Protocol (MCP) Working Group disagree on a design, and Noor, who is losing the argument, wants to take it straight to the project's senior maintainers.

For a design question within the group's scope, SEP-2149 (MCP Group Governance and Charter Template, a Final process proposal created 2025-01-15) requires a sequence. Working Groups make binding decisions in three steps, and each is attempted before the next:

1. **Lazy consensus**, the default: a proposal is announced with a deadline and silence counts as consent.
2. **Formal vote**, used when lazy consensus is blocked.
3. **Escalation** to Core Maintainers, carried out by the Lead when the vote has no quorum, does not pass, or has a contested result.

Noor's disagreement therefore goes through the group first. It reaches the Core Maintainers through the Lead if voting fails to resolve it.